Reconstructing everything that occurred on a user's laptop during a Claude Code or Cowork session is beyond what Anthropic's retained transcripts can support. Content is picked up at one point, when a request arrives at the Claude API, and any activity on the device that is never sent there goes uncaptured. This boundary applies to local sessions, which the Compliance API returns through its local session endpoints.